A nightly job that builds its request from the server's local calendar can ask for the wrong day's Claude Code metrics whenever local time and UTC fall on different dates. All dates in the Claude Code Analytics API are UTC, so the job should work out the day in UTC, as this Python snippet does:

```python
from datetime import datetime, timedelta, timezone

starting_at = (datetime.now(timezone.utc) - timedelta(days=1)).strftime("%Y-%m-%d")
```

The resulting YYYY-MM-DD string goes in the required `starting_at` parameter, which the API reads as midnight UTC of that day.